**Q: My Claude Enterprise admin key has `read:members` and `write:members`. I figured that covers groups, since groups are just collections of members. Does it?**

It doesn't, because groups have their own pair of scopes. On a Claude Enterprise Admin API key, group `GET` endpoints need `read:rbac_groups`, and group `POST` and `DELETE` endpoints need `write:rbac_groups`.

To list groups with `GET /v1/organizations/rbac_groups`, use a key carrying `read:rbac_groups`. To create, rename or delete a group, use one carrying `write:rbac_groups`. The scopes you already have apply to the member and invite endpoints, and `read:members` is also accepted by the custom-role endpoints. If you only need to read groups, a key with the read-only `read:org_audit` scope is another option, since it can call every user management `GET` endpoint.